**Review request: recording a CSV location on a new session**

*My agent and self-hosted environment already exist as `agent` and `environment` in my Python code. The input lives at `s3://my-bucket/data.csv`. What should my create call look like so my launcher can find that path?*

Add a `metadata` argument to the session creation call in the Python SDK:

```python
session = client.beta.sessions.create(
    agent=agent.id,
    environment_id=environment.id,
    metadata={"input_file": "s3://my-bucket/data.csv"},
)
```

The S3 location is now stored on the Claude Managed Agents (beta) session from the moment it's created. Only the reference is stored. Anthropic doesn't mount files into self-hosted sandboxes, so your spawn script or `--on-work` handler, which launches the sandbox, must retrieve the session with `GET /v1/sessions/{session_id}`, read `metadata`, and stage `data.csv` into the working directory before any tool runs.